A developer building booking software for fitness coaches needs each appointment to get its own Zoom meeting. The meeting must change when a client reschedules and disappear when it is no longer needed. He wants working code for the whole sequence.

The Zoom plugin's `build-zoom-rest-api-app` skill, in Anthropic's knowledge-work-plugins repository, provides `examples/meeting-lifecycle.md` for creating and managing Zoom meetings. It covers the Create → Update → Start → End → Delete flow, with full CRUD (create, read, update, delete) examples in curl and Node.js, plus webhook event integration.

For this use case the skill lists three files in order. `concepts/api-architecture.md` comes first, for the base URL and time formats. The lifecycle example comes second. `references/meetings.md` comes third, with all meeting endpoints, types and settings. The skill notes that similar patterns apply when building webinars.